**Decision Guide: Pacing a Zoom SDK Upgrade**

The SDK Upgrade Workflow in the partner-built Zoom plugin (anthropics/knowledge-work-plugins) answers several decisions that come up while upgrading a Zoom SDK integration. A *hop* below means one stage of the upgrade between two versions.

**Does the workflow fit this case?** It is intended for a customer who is multiple versions behind, for cases where breaking changes may lie between the current and latest versions, and for anyone who needs a defensible, version-by-version upgrade plan.

**Can the plan rely on the newest release notes alone?** No. An operating rule says never to assume that the latest release notes are enough, and another says always to process the intermediate releases between the customer's version and the target.

**Should releases be grouped or separated?** Patch and minor jumps can often share a hop. Major changes should each be isolated in a dedicated hop. The recommended route goes from the current version to the next safe checkpoint, then from that checkpoint to the next major boundary, and repeats until the latest version is reached.

**Fastest route or safest route?** For production upgrades, the workflow prefers the path with the smallest risk over the quickest one.

**Is it time to move to the next hop?** The current hop is first checked against the minimum validation set:

- SDK init/auth
- the join/start/session entry flow
- core media flows (audio, video, share), if applicable
- critical product-specific features that the customer uses
- cleanup/leave/disconnect behavior

If the current hop is unstable, the workflow says not to skip ahead to the next one.